Three months before graduation, Amara asked a chatbot to rewrite her resume. The result was polished but sounded like a stranger, full of phrases she would never say aloud in an interview. She is also unsure whether to pursue design or product roles, and she has had almost no interview practice.

All three concerns appear in the Claude Academy course AI Fluency for students. It covers how to use AI for career exploration, for improving a CV or resume, and for interview practice, with the condition that the student keeps their authentic voice throughout. Amara can take the course to learn how to get AI's help with weighing the two paths, strengthening her resume, and rehearsing answers while still sounding like herself. One section of the course applies its 4D Framework (Delegation, Description, Discernment, Diligence) to career planning alongside learning.